Color grading jobs at a film post-production house occasionally never return. The studio's assistant omits any maximum pause, so one overnight session simply sat there.

On the Claude API, async tools (for models that support them) let an application hold a `wait` call, leaving it unanswered until news arrives. The limit on one hold is the smaller of `timeout_seconds`, which Claude may set in the call, and `max_wait_seconds` in the wait tool's entry. With values of 120 and 600, the hold lasts at most 120 seconds. With neither set there is no limit, so the studio should consider its own. The API enforces neither value.

Long holds have a cost: a wait that outlasts the cache's lifetime loses the cache. The limit also covers just one wait, and Claude can call `wait` again. To give up on a stuck grading job, the application ends that async call.